**Our policy engine is strict and may deny Anthropic's recovery check. Would that keep the Inference hooks circuit breaker open?**

A deny resets it just as an allow does. The circuit breaker in Inference hooks (Claude Enterprise only) stops enforcement after sustained webhook failures from your AI security server. Beginning 3 minutes after the trip, Anthropic sends a synthetic test prompt, at most about once per minute. Any valid verdict closes the episode and enforcement resumes. What keeps the breaker tripped is another webhook failure, such as a timeout, a non-200 status or an unparseable body. In that case the checks continue. Configuration changes by an Owner stop the automatic checks.